**Keeping thinking off, or out of storage, while fixing the error**

Switching a request from `"disabled"` or `"between_tools"` to `"adaptive"` turns thinking on and adds output tokens, and `"adaptive"` is what `"drop_block"` requires. That beta value of the Claude API's `prefix_mismatch_behavior` also doesn't clean your stored history, so thinking remains there after you take out a secret, personal data, or injected text. In either situation, and wherever the setting can't be sent, clear the "bound to a different conversation" error on models with preserved thinking, such as `claude-opus-5-5`, by removing the invalid thinking by hand.